# Questions about measuring Claude model costs

**Why does my token count rise on newer Claude models?**
The same text costs about 30% more tokens on Claude 4.7 and later models. Judged per token, those models therefore appear pricier by construction. Use cost per solved task when comparing an older model with a newer one.

**How does pass rate affect cost per solved task?**
Failed attempts are billed too, so where an older model mostly fails, the pass rate decides what an upgrade saves. Terminal-Bench 3 is an example: at `high` effort, Claude Opus 4.8 solved 15% of tasks at $63 USD per solved task, and Claude Opus 5 solved 41% at $28 USD, which is 56% less.

**Is there evidence for the Haiku family?**
Yes, from a Claude Managed Agents task set with one run per model. Claude Haiku 5.5 at `medium` effort passed 93% of attempts where Claude Haiku 4.5 passed 62%, and each passed attempt cost about 84% less.

**Can I borrow a benchmark's effort setting for my research agent?**
Not reliably. Effort, which governs how much a model thinks, calls tools and verifies itself, has uneven effects on research tasks. Claude Fable 5.2 on DeepResearch Bench II scored 54.5% at `low` for $1.49 USD per task, 55.0% at `medium` for $2.16 USD, and 57.7% at `high` for $4.82 USD. Anthropic reports `high` as 3.3 points above `low` at 3.2 times the cost, with no measurable gain at `medium`. Claude Opus 5.5 on DRACO was far more sensitive, scoring 13.3 points worse at `low` than at `medium`. Measure the model you plan to ship.